**A short-lived entry cannot precede a long-lived one**

The fragment below looks harmless but is invalid on the Claude API. Its system marker creates a 5-minute cache entry, and the top-level field then asks automatic caching for a 1-hour entry later in the prompt.

```json
{
  "system": [
    {"type": "text", "text": "<instructions>", "cache_control": {"type": "ephemeral"}}
  ],
  "cache_control": {"type": "ephemeral", "ttl": "1h"}
}
```

Turning it around, with an hour on the explicit marker and 5 minutes on the tail, is permitted. The requirement at work is the TTL ordering rule, under which longer lifetimes come first within a request.